# Timeline of a Zoom RTMS stream in the Python SDK

The RTMS SDK quickstart in the partner-built Zoom plugin (`anthropics/knowledge-work-plugins`) includes a Python program that receives RTMS media from Zoom. Here is its sequence, in order.

**Start-up.** The program runs `import rtms` and calls `load_dotenv()`. Two variables must be present, `ZM_RTMS_CLIENT` (client ID) and `ZM_RTMS_SECRET` (client secret). `ZM_RTMS_PORT`, shown as 8080, and `ZM_RTMS_PATH`, shown as `/webhook`, optionally set the webhook server's port and path. `rtms.run()` starts the main loop.

**A webhook arrives.** The function marked `@rtms.onWebhookEvent` pulls `event` and `payload` out of the webhook dict, then reads `rtms_stream_id`.

**The stream starts.** A new client is stored in the `clients` dict under that stream ID, and decorators attach its callbacks. `client.join(payload)` works with a `meeting_uuid` or a `session_id` alike.

```python
client = rtms.Client()
clients[stream_id] = client

@client.onTranscriptData
def on_transcript(data, size, timestamp, metadata):
    text = data.decode('utf-8')

@client.onJoinConfirm
def on_join(reason):
    print(f'Joined: {reason}')

@client.onLeave
def on_leave(reason):
    print(f'Left: {reason}')

client.join(payload)
```

The four-argument transcript callback is specific to Python; JavaScript's takes `(data, timestamp, metadata)`.

**Join and leave are reported.** The Python example only prints each `reason`. The quickstart's JavaScript error-handling pattern goes further: a non-zero `reason` in `onJoinConfirm` means the join failed, and `onLeave` deletes the client from the map and can optionally reconnect after an unexpected disconnect, waiting 2000 ms with `setTimeout`.

**The stream stops.** On `meeting.rtms_stopped`, `webinar.rtms_stopped` or `session.rtms_stopped`, the handler cleans up:

```python
if stream_id in clients:
    clients[stream_id].leave()
    del clients[stream_id]
```